**Worked example: a door that will not open, with RPG Maker Helper by oasis-b**

Suppose a developer is building a game in RPG Maker MZ, and a door that should open after a quest stays shut. The developer has added RPG Maker Helper by oasis-b, a Claude plugin for RPG Maker MV and MZ projects.

The question matches the plugin's skill, rpg-maker-helper. That skill is meant for users working on an MV or MZ game who ask why an event, door, quest or switch fails to do what they expect. It equally covers users who ask how something in their project works or who want bugs found.

A first move is to look at the map that holds the door:

```
/explain-map
```

This command takes one RPG Maker map and walks through it, describing the exits, the events and what happens where.

If the developer suspects that the door depends on a switch set on some other map, the next command is:

```
/trace
```

It follows a switch, variable, item or quest across the whole RPG Maker game and finds why something does not happen. In this case the developer could trace either the switch or the quest.

To see where the door's map sits among the others, the developer can run:

```
/world-map
```

The result is a diagram that draws every RPG Maker map and shows how the maps connect.